The header of the claude-for-manufacturing plugin's intake form has six required fields: `contract_version`, `site` (which plant would build the work), `customer`, `received_at`, `source_documents` and `field_sources`. The `source_documents` list covers every file in the package, with name, type and page count. Three header fields are marked "Degrades" and may be null: `contact`, `rfq_reference` and `response_deadline`. One field is optional, `supersedes_rfq`, and it is set when the RFQ (request for quote) revises an earlier one.